**Does Rhizome AI's FDA coverage stop at approvals and labels? I assumed enforcement material wasn't in there.**

It goes further than that. According to Rhizome AI's Claude Marketplace listing, the FDA datasets include warning and untitled letters, 483s and inspections, recalls, and CRLs. On the approvals side they cover drugs, biologics and devices through Drugs@FDA, the Purple Book, the Orange Book, 510(k)/De Novo and PMA, along with DailyMed labels. The listing also names guidance (including product-specific guidance), advisory committees, orphan designations, clinical trials, the CFR and the Federal Register. One FDA area sits apart: the adverse event databases FAERS and MAUDE appear among the additional databases for Enterprise accounts.